**Writing cleanup logic for Claude Managed Agents. Should the `session.status_terminated` branch mark the job as failed in my database?**

Not on that event alone. Managed Agents sends `session.status_terminated` whenever a session ends, and a session can end by completing its work or by hitting an error. Marking every termination as a failure would mislabel the jobs that finished normally. Decide success or failure from other evidence in the session's events, such as whether a `session.error` (the event that reports an error during processing) appeared and what the agent actually delivered.

One thing holds for both endings: the session is irreversibly unusable once it terminates. Your cleanup branch can safely treat it as closed for good and stop sending events to it.